**Glossary: Identifiers You Meet on Claude Models on Google Cloud (Google managed)**

These entries cover strings that appear in URLs, request bodies, IAM settings and build files for the Google-managed Claude offering on Google Cloud's Agent Platform.

**`:rawPredict`** ends the Agent Platform endpoint URL for an ordinary, non-streaming request.

**`:streamRawPredict`** replaces that suffix when the request streams its response.

**`anthropic_version`** declares the version for a request. With cURL it belongs in the request body, and not in a header. The Anthropic SDK fills it in for you, choosing the same API version that it uses with the Claude API.

**`vertex-2023-10-16`** is one value that a cURL request can give `anthropic_version`. The other is API version **`2026-10-21`**.

**`aiplatform.endpoints.predict`** is the IAM permission that the calling identity's role must contain. The identity also needs a Google Cloud project that can use Agent Platform.

**`roles/aiplatform.user`** is the ID of the Agent Platform User role, one example of a role that carries that permission.

**`AnthropicVertexClient`** is the C# SDK client for this offering.

**`Anthropic.Vertex`** is the package that supplies the C# client:

```bash
dotnet add package Anthropic.Vertex
```

**`VertexBackend`** is how the Java SDK supports this offering.

**`anthropic-java`** and **`anthropic-java-vertex`** are the two artifacts that a Java build declares together. Both belong to group `com.anthropic` at version 3.27.0, and either Maven or Gradle can pull them in. The Gradle form is:

```kotlin
implementation("com.anthropic:anthropic-java:3.27.0")
implementation("com.anthropic:anthropic-java-vertex:3.27.0")
```